Assessing the quality of processes within a system is the job of quality management, a term that covers both quality assurance (QA) and quality control (QC). A clinical trial protocol should give a brief account of its plans for this work. In the NIH/FDA template for Phase 2 and 3 trials, packaged with the clinical-trial-protocol skill in the anthropics/healthcare GitHub repository, that account belongs in Section 10.1.8, titled Quality Assurance and Quality Control.